**I read my Gmail inside the Outlook app, so Claude for Outlook should work on it since it's all Outlook anyway, right?**

It won't. The kind of mailbox matters, not only the app you view it in. Claude for Outlook does not support Gmail, Yahoo, iCloud, IMAP, or POP accounts, even when they are set up in Outlook.

The add-in needs a mailbox on Exchange Online through Microsoft 365. Mailboxes hosted on Exchange on-premises are unsupported too, as are shared mailboxes and mailboxes you open as a delegate. If you have your own Exchange Online mailbox, use Claude for Outlook with that account in Outlook on the web, or in Outlook on Windows or Mac with a Microsoft 365 subscription.